Someone at an escape-room company is thinking of trying a different schema version for the puzzle-hint agents, but first needs to know which beta opt-in the current commands send, since no script names one.

Commands in the `ant` CLI's `beta:` namespace, which holds beta resources such as agents, sessions, deployments and environments, attach the appropriate `anthropic-beta` header automatically. The `--debug` flag confirms the value by printing the exact HTTP request and response to stderr, with API keys redacted:

```bash
ant --debug beta:agents list
```

Among the request headers is the line that the CLI supplied:

```text
Anthropic-Beta: managed-agents-2026-04-01
```

That value is the default for listing agents. The `--beta <header>` flag is needed only to override the default, for example to opt into a different schema version. The same check works for other `beta:` commands.